**I already script workspaces and invites with the Admin API in Python. Are end-customer profiles just one more resource in that same namespace?**

They aren't. User profiles, which register your end customers so that requests can be attributed to them, form an API separate from the Admin API. Workspace and invite calls sit under `client.beta.organization`, while profiles come from a top-level accessor in the Python SDK, `client.user_profiles`:

```python
profile = client.user_profiles.create(
    name="Example Corp",
    access_type="passthrough",
    external_user_details={"reference_id": "cust-123"},
)
```

The credentials differ as well. On the Claude API, the `/v1/user_profiles` endpoints take a Developer API key or a token with the `workspace:developer` scope, from a person or service account with the developer role or higher. The Admin API key from your existing scripts won't do for these calls.